# Worked example: two roles using Claude Science in a HIPAA organization

An Enterprise organization with HIPAA compliance enabled uses custom roles. Analysts will run Claude Science code in the virtual machine on their Macs and Windows PCs. Engineers will also connect a server over SSH through **Add compute**. The Owner has already turned on **Members' computers**, **SSH**, **Desktop**, and **Computer access** for the organization. Protected health information (PHI) stays out, because Claude Science is not HIPAA eligible.

**Permissions.** The analyst role gets **Local code execution**. The engineer role gets that permission plus **Claude Code** and **Computer access**, the two extras a role needs for **Add compute**.

**A step before granting Claude Code.** Adding an SSH machine requires Claude Code access, and two engineers don't have it yet. The Owner asks them to copy any work they need out of their Cowork task folders first. Once they have access, their computers can permanently delete Cowork tasks idle for more than 30 days, by default.

**App versions.** Everyone updates the Claude desktop app to 19.39161 or later and turns on **Let Claude Science run code on this computer**. Had the organization limited SSH by role, members would need 20.35637.0 or later once available, and the Owner could leave **SSH** off until they updated.

**First analysis.** An analyst attaches a data file to the chat, but code in the virtual machine cannot read chat attachments in a HIPAA organization. She selects **+** in the message box, then **Add folder**, and picks the folder holding the file. Claude also cannot add files from her computer, or from the SSH server, to the chat.